Curators at a science museum ask for more Claude allowance while preparing exhibitions. The IT developer's helper script grants the new figure, then a person has to track down the original ask, which still sits open.

The script uses the wrong one of two writes in the Spend Limits API (Claude Enterprise organizations only). Both create a per-user override, a cap for a single member. `POST /v1/organizations/spend_limits` writes it and leaves any pending increase request untouched. `POST /v1/organizations/spend_limit_increase_requests/{id}/approve` resolves the request and writes the override in one call.

When a member has asked, approve. In the Python SDK's beta namespace, with an Enterprise Admin API key that has `write:spend_limits`:

```python
client = anthropic.Anthropic()

increase_request = client.beta.organization.spend_limits.increase_requests.approve(
    "slir_01AbCdEfGhIjKlMnOpQrSt", amount="75000", suppress_notification=True
)
```

`amount` is the new cap in minor units such as cents. Pass `suppress_notification` when your own system tells the requester.